**Using your own skill and a pre-built skill in one request**

Some tasks call for both your organization's knowledge and one of Anthropic's ready-made document skills, such as applying brand rules while building slides. A single Messages request to Claude can carry both. In the October 15, 2025 Claude Cookbook tutorial, written in Python, each skill gets one entry with a type, an ID and a version, and both entries go in the `skills` list of `container` on the beta Messages call. `brand_skill_id` below is the ID returned when the custom skill was uploaded.

```python
container={"skills": [{"type": "custom", "skill_id": brand_skill_id, "version": "latest"},
                      {"type": "anthropic", "skill_id": "pptx", "version": "latest"}]}
```